**Claude Enterprise org here. Can I break the analytics reports down per API key or check our batch share?**

No. For a Claude Enterprise organization, the Usage and Cost Analytics API can't split reports by API key, workspace or service tier. That rules out per-key reads and per-workspace reads, and it also rules out the batch share, which comes from the service tier split. A second limit applies if your plan is seat-based: both `GET /v1/organizations/analytics/usage` and `GET /v1/organizations/analytics/cost` then reflect usage credits only. Read the totals with that in mind before treating them as a cost profile.